A 429 Too Many Requests response during a Claude Enterprise user management script means an Admin API limit was passed. Which one depends on the call. Creating invites is capped separately at 1,200 requests per hour. Other calls, such as listing members or reading groups, draw on a common allowance per organization, which is the shared rate limit of 100 requests per minute.